**Q: I scoped a `web_search` deny to one sensitivity label in the Claude Office add-in's `access_policies`. I assumed documents without that label get web search immediately. Is that so?**

Not immediately. A feature named in an `open_file` statement, the resource type for the document currently open, stays off until the add-in has read that document's label, whether or not the document matches the rule. If the label can't be read, the feature stays off.

The scoping itself is valid, because every action slug can be scoped to `open_file`, and a statement with no resource works with any slug as well. The other resource type, `uploaded_file` (a file attached to the conversation), is more limited: it is evaluated only for the `file.upload` action.